A developer at a catering company launches a menu-costing run from Python using the key she was given for the company's agent server. She opens the server's console in her browser, selects **Sessions**, and finds no trace of the run, although the script printed an ID.

The session exists. On self-hosted Claude Managed Agents, a session started with the server API key appears in the console only to administrators, and she isn't one. An administrator would select **Sessions** and then the session. She can follow it from her terminal by passing the printed ID to the `ant` CLI, in place of this example:

```bash
ant beta:sessions connect sesn_011CZkZAtmR3yMPDzynEDxu7
```

The command must run where `ANTHROPIC_BASE_URL` and `ANTHROPIC_API_KEY` point at the company's server. Like the console, it shows the session's status.